Hoping to start each session lean, the author of a warehouse picking assistant marked all of its tools with `defer_loading: true`. The Claude API now rejects the opening request with a 400.

A request should keep at least one non-deferred tool in `tools`. A tool search tool counts, so adding one, or removing the flag from a single everyday tool such as `find_bin`, fixes the error.

There is one exception. An all-deferred `tools` array is accepted when two conditions both hold: the request sends the beta header `inline-tools-2026-09-15`, and `messages` holds a `tool_addition` block, the block that adds a tool from an appended `role: "system"` message. The header alone doesn't lift the 400. This route has a price: the first tool defined by value, meaning with its full definition in the message, costs one full cache miss.